For streaming, the Claude API reference is `https://platform.claude.com/docs/en/build-with-claude/streaming.md`. It documents three things. The first is the streaming event types, which are the kinds of events that a streamed response delivers. The second is a set of SDK examples showing streaming in code. The third is the best practices for working with streamed responses on Claude Platform.